Priya has just taken over internal tooling at a logistics firm. Her colleagues use Claude in three places: some in the browser, some in the terminal, and some through code. She keeps hearing five different names for ways to customize it, and she wants one explanation of which is for what.

Anthropic published a guide for this question on March 5, 2026, titled "Skills explained: How Skills compares to prompts, Projects, MCP, and subagents." It is filed under Claude apps and the Claude Platform. The guide breaks down each agentic building block, explains when to use which, and shows how to combine them. It addresses all three of Priya's groups: people building workflows in Claude Code, people creating enterprise solutions with the API, and people working on Claude.ai. The listed reading time is 16 minutes.